A community organizer who runs a hobby chat server has heard that Anthropic makes a Claude add-on for Discord. She searched the folder of Anthropic's internal plugins on GitHub, found nothing for it there, and wonders whether she has the wrong repository.

The repository, anthropics/claude-plugins-official, is the right one, but she needs its other folder. According to the README, `/external_plugins` holds two kinds of plugins. The first kind is third-party plugins that were added before submissions moved to claude.ai/directory/manage. The second is Anthropic's channel plugins, and the README names four: Discord, fakechat, iMessage and Telegram. Despite the folder's name, then, some of its contents are Anthropic's own. The `/plugins` folder she searched first is for internal plugins developed and maintained by Anthropic, and the Discord channel plugin sits under `/external_plugins`.